A general counsel has a written company policy on AI and a vendor contract waiting on her desk. She worries that the two say different things and that nobody will notice until after signature.

The `/vendor-ai-review` skill in the `ai-governance-legal` plugin, part of Anthropic's `anthropics/claude-for-legal` GitHub repository, has a step for this called the AI policy consistency check. The skill instructs Claude to cross-check the vendor's AI terms against the team's AI policy commitments stored in this file:

```
~/.claude/plugins/config/claude-for-legal/ai-governance-legal/CLAUDE.md
```

Claude is told to flag every mismatch between the two. The skill gives its reason in one sentence: "One of them has to change." Either the policy moves or the vendor terms do. The result appears in the report's AI policy consistency section, marked 🟢 Consistent or 🟡 Flags with a list.